**Q: Can I control how many issues Claude Code's review reports? Sometimes I only want the top handful, and sometimes I want the whole lot.**

Yes, use the `--max-findings` flag of `/code-review`, which requires Claude Code v2.1.288 or later. A number replaces the review's usual limit, so the review reports up to that many findings, and `all` lifts the limit:

```text
/code-review --max-findings 5
/code-review --max-findings all
```

One ceiling remains. When the review reports through the `ReportFindings` tool, as it does in a host application that requests the findings list, such as the desktop app, it reports at most 32 findings. Interactive values are also remembered for later reviews until you pass `--max-findings default`.